A team lead at a design agency already has an AI model available in her company's chat workspace, but her colleagues rarely use it. She wants to see how people who use such an assistant every day actually phrase their requests and where they put it.

Anthropic published an on-demand webinar that addresses this, titled "How Anthropic works with Claude Tag in Slack". Claude Tag is Claude in Slack, addressed as @Claude. In the session, the people who built Claude Tag and the people who use it show how they work with it, down to which Slack channels it lives in and which prompts they write. The featured speakers are Cat Wu, Head of Product for Claude Code at Anthropic, and Alexander Bricken, Member of Technical Staff at Anthropic. Since the webinar is on demand, she can watch it when it suits her schedule.